With the security review started, Ahmed, a systems administrator at a logistics company, wants to know which controls to look at before any employee tries the combined chat and Cowork experience. He has been clicking through menus without a list.

The rollout plan for unified Claude on Claude Enterprise, where chat and Cowork become one experience, has a stage for this. It is the second of four, called check settings, and it sits between the start of the security review and the pilot. In it, Ahmed reviews six areas:

- network egress
- connectors
- sharing
- remote control
- approvals
- Efficient mode

He also confirms that two settings are on: Chat, and Cloud code execution and file creation. The six areas are for review, while those two settings have a required state. After this stage he moves on to a pilot with a small test group.